The Cowork side panel makes the Claude in Chrome side panel run as a Claude Cowork session. An Enterprise owner turns it on in three steps:

1. Enable Cowork in the cloud in Organization settings > Cowork.
2. Go to Organization settings > Claude in Chrome and toggle **Enable for your team** on.
3. Deploy the extension through Chrome management tools, or have users install it from the Chrome Web Store.

With the HIPAA configuration applied to Claude Code (local mode) and Cowork (local mode), Cowork in the cloud isn't available, so the classic side panel remains.